Loops is a plugin listed in the Claude marketplace at claude.com/marketplace/plugins/loops, where it carries the tagline "Run Loops with Claude". According to the listing, the plugin lets a user work with Loops without leaving Claude. The listing describes the way of using it in one line: "Just tell Claude what you want to do."